**Q: Cache write vs. cache read in Claude prompt caching: which request does which?**

The initial request writes, and follow-up requests read. When you first send content to the Claude API with prompt caching, Claude does its normal preprocessing (tokenizing, creating embeddings, adding context) and writes the results to the cache. Later requests containing the same content read those results back instead of recomputing them. Suppose you send a large document with a first question, then four more questions about it: the first call writes, and the other four read, provided each arrives while the cached content is still alive. The default lifetime is 5 minutes, and each reuse refreshes that timer at no extra cost.